Tomás, a backend developer, has an agent built with the Claude Agent SDK in Python whose knowledge base lookup reads a local JSON file. He wants it to query the company's real search service, and he assumes he must rewrite the tool's description so that the model understands the change.

He doesn't need to. A Python function decorated with `@tool` has a fixed contract made of its name, its description and its input schema. The model doesn't know or care whether the code behind that contract reads JSON or calls an API. Tomás keeps these lines exactly as they are:

```python
@tool(
    "search_knowledge_base",
    "Search the internal knowledge base for articles matching a query.",
    {"query": str},
)
async def search_knowledge_base(args: dict) -> dict:
```

He replaces only the function body beneath them. The agent's behavior stays the same, and only the data source changes.